An admin on a Claude Enterprise plan who wants a custom role to include beta and research preview features along with everything else doesn't need to switch on features one at a time. The bulk setting for this is "All capabilities." For a role that should receive only features that have reached general availability, the matching choice is "All generally available." Both sit under Capability access, found on the role editor's Capabilities tab while a role is being created or edited in Organization settings > Roles.